An animal shelter's developer wrote an MCP server with a tool called `list_kennels` and wants to refer to it in an agent's settings. She isn't sure whether the name she gave it in her own code is the right one.

In Claude Managed Agents on Amazon Bedrock (beta), MCP tools reach agents through Amazon Bedrock AgentCore Gateway. Anything placed behind the gateway, such as an AWS Lambda function or your own MCP server, is called a target. The gateway names each target's tools with this pattern, using three underscores:

```
<target>___<tool>
```

A `search_tickets` tool on a target named `tickets` becomes `tickets___search_tickets`. If her server is registered as a target named `shelter`, her tool is `shelter___list_kennels`. That full name, as it appears in the gateway's tool list, is what a `configs` entry in the MCP toolset needs.